**Design note: recognizing a budget pause on the Managed Agents event stream**

Our service consumes events from Claude Managed Agents sessions (beta, header `managed-agents-2026-04-01`) that were created with a budget, a hard cap on spend at public list rates. This note fixes how we interpret the events around the cap.

**State model.** We record a capped session as paused, not dead. The platform leaves it idle with `stop_reason` set to `budget_reached`, and its history and sandbox survive as they do for any idle session.

**Expected sequence.** As each thread pauses, a `session.thread_status_idle` event arrives with `budget_reached`. A `session.usage` event follows with cumulative usage and list cost. Then comes `session.status_idle` with `budget_reached`. The usage event always sits immediately before that idle event, so we store its figure as the cost at the moment of the pause. Where workflow runs are open, each one not already idle also receives `workflow_run.status_idle`.

**Authoritative signal.** We key on the session's `stop_reason` rather than a thread's. A thread can say `end_turn` when its final request finished the turn and crossed the cap at once, even though the session as a whole reports `budget_reached`.

**Async tools.** For sessions with async tools, an idle event with `requires_action` may show up ahead of `budget_reached`. Once we send the confirmation or tool result, the session can return to `running`, make no model request, and then go idle with `budget_reached`. The consumer therefore must not read that `running` status as proof that the model is working again.